An empty string is the initial text of a text block in a Claude API response streamed over raw HTTP as Server-Sent Events. The block is announced before its words arrive:

```
{"type":"content_block_start","index":0,"content_block":{"type":"text","text":""}}
```

When the block is finished, a short event closes it without repeating the content:

```
{"type":"content_block_stop","index":0}
```

The number shared by both events, `0` here, ties them to the same block. It is carried in the `index` field, which the content block events include.